**So once I have the Amazon Location Service plugin, I just ask Claude in plain English for the location feature I want?**

Yes. The plugin is used by asking Claude to help add location features to your project. Its listing in the Claude plugin marketplace gives five example prompts:

- "Add an interactive map to my web app using Amazon Location Service"
- "Implement a places search autocomplete with Amazon Location Service"
- "Calculate a driving route between two addresses and display it on a map"
- "Set up geocoding to convert addresses to coordinates in my app"
- "Add address verification to my checkout form using Amazon Location Service"

Each example is an ordinary sentence that names a feature, and three of the five mention Amazon Location Service by name.